Letting the model choose its own amount of thinking, with effort as the steering control, is how Claude Fable 5.2, Claude Opus 5.6, Claude Sonnet 5.6, Claude Haiku 5.5 and the legacy Claude Opus 5 work. On the first three the mode is always on, a qualifier that Claude Haiku 5.5 and Claude Opus 5 do not carry. Earlier Claude models have a manual alternative, extended thinking, which is set through `budget_tokens`. The mode in which the model decides is named adaptive thinking.